**Q: Before/after example for async `with_raw_response` on the Messages API, Python `anthropic` 0.x vs 1.x?**

This version logs the request ID header and the body text, then parses the message. `client` is an async client such as `AsyncAnthropic`.

```python
# 0.x
raw = await client.messages.with_raw_response.create(...)
print(raw.headers["request-id"], raw.text)
message = raw.parse()

# 1.x
raw = await client.messages.with_raw_response.create(...)
print(raw.headers["request-id"], await raw.text())
message = await raw.parse()
```

The request line is identical in both. Two expressions differ: `raw.text` becomes the awaited method call `await raw.text()`, and `raw.parse()` gains an `await`. The header lookup stays put, since `.headers` remains an ordinary attribute on the `AsyncAPIResponse` that 1.x returns.